**`id_token` versus `access_token`**

`id_token` and `access_token` both appear in the Sign in with Claude (beta) token response, next to `token_type`, `expires_in` and `scope`:

```json
{
  "access_token": "EXAMPLE_ACCESS_TOKEN",
  "token_type": "Bearer",
  "expires_in": 3600,
  "id_token": "EXAMPLE_ID_TOKEN",
  "scope": "openid email"
}
```

Sign-in depends on `id_token`, a JSON Web Token (JWT) in which Anthropic signs a set of facts, called claims, about the user. Validate it before using any claim. Signing a user in doesn't need `access_token`.